"Manage SSO," in the Authentication section of the settings, is where a single sign-on (SSO) credential gets updated in Claude or Claude Console. Team and Enterprise plans reach it at claude.ai/admin-settings/organization, and Console organizations at platform.claude.com/settings/identity. After clicking it, the admin updates the credential for the connection type (a certificate for SAML, a client secret for OpenID Connect) and saves the changes. Clicking "Test sign-in" on the same page then confirms that everything works.